**The three stages of a cited response**

A Messages API request that uses Claude's citations feature passes through three stages. The developer acts in the first, the API in the second, and the model (any active Claude model, for instance `claude-sonnet-5-6`) in the third.

*Stage one: supplying documents.* The developer includes documents in the request and enables citations on them. The choice of document type matters, because it determines what happens next.

*Stage two: processing.* The API chunks the contents, which means that it divides them into citable units. Text extracted from a PDF is split into sentences, and a plain text document receives the same sentence-level treatment. A custom content document is handled differently: the developer provides a list of content blocks, and the API leaves those blocks intact without chunking them further.

Automatic sentence chunking is the default for PDFs and plain text. When an application needs tighter control over citation granularity, custom content is the type to choose. Bullet points and transcripts are typical cases. A packing list can be sent with one bullet per content block, and a podcast transcript with one speaker turn per block, so that each item is a citable unit of its own.

*Stage three: answering.* Claude responds with citations. The reply might consist of multiple text blocks instead of a single one. Any of these blocks can contain a claim that Claude makes together with a list of citations supporting that claim, and each citation refers to a specific location in a supplied document.